Claude Tag, the @Claude that lives in Slack channels, starts with no access to anything. It gains access only when an Owner of the Claude organization provisions an identity for it. That identity has its own service-account credentials, called an "access bundle". The Owner scopes the bundle either to the whole Slack workspace or to specific channels.